# The Four Phases of the incident-response Skill

Anthropic's GitHub repository anthropics/knowledge-work-plugins contains an Engineering plugin, and one of that plugin's skills is incident-response, defined in the file `engineering/skills/incident-response/SKILL.md`. The skill manages an incident from detection through postmortem. It divides the work into four phases that run in a fixed order: Triage, Communicate, Mitigate and Postmortem.

**Phase 1, Triage,** establishes the size of the problem. Severity is assessed on a scale from SEV1 to SEV4, the affected systems and users are identified, and roles are assigned. The skill lists those roles as IC, comms and responders.

**Phase 2, Communicate,** tells people what is going on. It covers drafting an internal status update, drafting customer communication if that is needed, and setting up a war room and a cadence.

**Phase 3, Mitigate,** keeps the record while the problem is being fixed. The mitigation steps taken are documented, a timeline of events is tracked, and resolution is confirmed.

**Phase 4, Postmortem,** looks back at the incident. Its product is a blameless postmortem document, meaning one that focuses on systems and processes rather than on individuals. The phase includes a reconstruction of the timeline, a root cause analysis that uses the 5 whys (five successive "why" questions that lead from the symptom to the root cause), and action items that each have an owner.

The timeline figures in two phases: Phase 3 tracks events, and Phase 4 reconstructs them. Customer communication is the one item that the workflow marks as conditional, with the words "if needed."